**We have 25 organization webhook endpoints but the list call returned 20. Did five vanish?**

No, you're seeing the default page size. `GET /v1/organizations/webhooks`, part of the Claude API's organization webhooks beta, returns at most 20 endpoints unless you ask for more. Set `limit` to raise that, up to 100.

You can also paginate. When the response has `has_more` set to `true`, take its `last_id` and send that value as `after_id` on the next request to fetch the following page.

For reference, an organization that has registered nothing gets an empty list:

```json
{
  "data": [],
  "has_more": false
}
```